**I want all Code work in Claude Desktop to happen on our servers instead of on laptops. Is there a switch, and anything I should check before flipping it?**

The switch is `disableDesktopLocalSessions`. Setting it to `true` turns off Code sessions that run on the device:

```json
{
  "disableDesktopLocalSessions": true
}
```

Check SSH access first. Make sure that the `sshHostAllowlist` that applies on the device, which is the list of hosts that Claude Desktop may connect to, allows the hosts your users need. If SSH remote sessions are off as well, users can start neither a local session nor an SSH one. Where you set the key depends on how devices receive their configuration.